**Glossary: the vocabulary of latency testing on a Claude API eval**

These terms belong to the measured search, a staged method for cutting the latency of a Claude API workload by weighing many changes against each other on an eval.

**Baseline.** The current setup, before any change. It is present in every pass, so each candidate is always compared with what runs today.

**Configuration.** One model, one effort level and one thinking setting taken together. Caching is not part of the definition. It is measured first, and only afterwards are the three settings swept jointly, with each resulting triple counted as one configuration.

**Combination.** A set of changes switched on at the same time. The word applies to the changes that remain once caching, model, effort and thinking are dealt with. Each remaining change is first measured once by itself, and combinations are then tried only on the configurations that did best in the sweep.

**Pass.** One execution of a set of configurations over the same tasks, interleaved with one another and with the baseline. "Run" is another name for the same thing.

**Full pass.** A pass that covers the whole eval, minus any tasks that were set aside.

**The two results.** The search ends with a pair of setups: the best one that costs no more than today's, and the best one that stays within the cost limit per task.

**Fresh pass.** The final re-run of both results. The figures reported are taken from this pass, not from the earlier stages in which the two setups were selected, and the decision about what to adopt rests on them.